**Lookup table: which escape hatch in the Anthropic TypeScript SDK fits the job**

The types in `@anthropic-ai/sdk` cover the documented Claude API. Several needs fall outside them or below them, and each has its own mechanism.

| Need | Mechanism |
|---|---|
| Call an endpoint that has no method | `client.get`, `client.post` or another HTTP verb method |
| Send an extra value on a call that silently drops it | `query` or `body` request option |
| Add a header | `headers` request option |
| Read a response property missing from the types | A cast or `// @ts-expect-error` |
| Adjust `fetch` settings but keep the function | `fetchOptions` |

**Endpoints.** The verb methods take a path and options, and they honor client options such as retries:

```typescript
await client.post("/some/path", {
  body: { some_prop: "foo" },
  query: { some_query_arg: "bar" }
});
```

**Dropped values.** Extra parameters vanish on `DELETE` requests and on calls without query or body parameters of their own. There, the request option goes last:

```typescript
await client.messages.batches.retrieve(id, {}, { query: { baz: "value" } });
```

Both `query` and `body` replace what the method would have sent.

**Response properties.** Whatever extra properties the API returns stay on the object, since the SDK doesn't validate or strip them. With `some_prop` as a placeholder name:

```typescript
const extra = (message as Anthropic.Message & { some_prop?: string }).some_prop;
```

**Fetch settings.** `fetchOptions` holds `RequestInit` options and is accepted at client creation or per request. When both are given, the request-specific options override the client's. Proxies use the same object, with options that differ by runtime.